A team lead wants to learn what network access a new kind of agent needs by letting it ask. She tells her agents to read the instructions and request what they lack, then finds no requests waiting for review.

The openshell-policy project in anthropics/claude-quickstarts had the same outcome on NVIDIA OpenShell 0.1.2 under the docker driver. OpenShell's policy advisor guide, which agents need in order to file policy proposals, never reached the workload. Agents told to read it found `policy.local` but would not guess its API, so they filed no proposals. The project's workaround is to put the guide into the image itself: its sandbox image copies OpenShell 0.1.2's guide in from `sandbox/openshell-skills/`. That copy can be dropped once OpenShell delivers the guide to the workload.